The last two steps in the Common Room plugin's my-company-context.md reference are "Session context" and "Ask once". The first tells Claude to check whether the user has already described their product, ideal customer profile (ICP) or value proposition in the current conversation. The second applies only if company context isn't available from the `Me` object, the Common Room lookup, web search or the session. Claude then asks, once per session: "To tailor my recommendations, can you briefly describe what your company does and who your ideal customers are?"